Projects still on Claude Opus 4.1 or Claude Opus 4.5 should open their tool-handling code before switching the model ID to `claude-opus-5-6`. The part to inspect is the place where the application takes in what the model passed to a tool. For Messages API migrations to Claude Opus 5.6 from either of those models, this review is the step of checking how you read tool input.